**Two ledgers for a contract-drafting tool**

A small team sells a drafting assistant that assembles long supplier contracts and calls a slow clause-comparison job. Their code tracks two numbers per conversation, billed input and remaining room, and it assumes the two always move together.

That assumption has an exception once the team adopts async tools on the Claude API, on a model that supports them. Async tools let an application answer a slow custom tool call immediately and send the output later, and they rely on the wait tool, which lets Claude wait for a result:

```json
{ "type": "wait_20261101", "name": "wait" }
```

While this entry is in `tools`, the API might add a short paragraph to the system prompt. The paragraph isn't counted as input tokens, yet it does occupy part of the context window. The team therefore leaves a little slack in the room calculation. They never write or parse that paragraph themselves.